Outcomes in Claude Managed Agents lets an agent check its work against a quality bar and self-correct until the output is good enough, without a human needing to review each attempt. The bar might be a structural framework, a presentation standard, or a set of requirements that must be met. Anthropic says outcomes is particularly useful for tasks that require attention to detail and exhaustive coverage. It also works for subjective quality, the company says, such as whether copy matches a brand voice or a design follows visual guidelines.